Hannah is a translator who spends her working day at one computer. She keeps claude.ai open among thirty other browser tabs, and she loses track of it constantly. Her fix so far has been to drag that tab into its own window and park it at the edge of the screen. She asks a colleague whether anything other than the website exists for someone who works at a desk.

The option to look at is Claude Desktop. It is an interface for accessing Claude in its own right, counted separately from Chat at claude.ai, which is what she has been using. The full set of interfaces consists of Chat (claude.ai), Claude for iOS, Claude for Android, Claude Desktop, and the Claude Console / API. Since Hannah works at a computer and wants an alternative to her browser tab, Claude Desktop is the entry that fits. It can also be opened with a link.